When building a request that retrieves one organization role from the Claude API, two listed headers matter, and only one of them is marked optional. The optional one is `x-api-key`, which takes a string. The other, `anthropic-version`, takes a string as well and carries no optional marking; `2026-10-21` is the value used in the example call. These are the headers defined for the Get Compliance Role endpoint, `GET /v1/compliance/organizations/{org_uuid}/roles/{role_id}`.